An engineering director at a scheduling software company wants faster pages but fears that one big rewrite could break a release. She is considering fixing things piece by piece and wants to know what that approach costs.

Anthropic's article "Optimize code performance quickly," published October 6, 2025, describes this as incremental refactoring: replacing inefficient code with proven alternatives by optimizing database queries, implementing caching and refactoring algorithms. Its benefit, according to the article, is that it minimizes deployment risk, which answers her main worry. The cost is coordination across multiple engineers and extensive testing. The article adds that large-scale optimizations span repositories and require understanding complex interactions between system components, so she should plan for both people and test time when scheduling the work.